A lab manager at a biotech company approves the same connector request many times a day while working in Claude Science (beta). A connector links Claude to an outside service. His approval prompt for this one has no **Always allow** choice, so he keeps approving each request as it comes.

His company is on an Enterprise plan, and he has a custom role. In that situation the fix belongs to an Owner of the organization. He asks an Owner to open **Organization settings > Roles** at https://claude.ai/admin-settings/roles and set that connector to **Always allow** for his role. The setting concerns one connector and one role, so his request should name both. This fix is for people with custom roles on Enterprise plans whose prompt lacks the option.